A craft brewery tracks fermentation tanks through a vendor's command-line program, which signs in with a service-account credential. The brewers want an agent on Claude Managed Agents to check tank readings. The vendor has no MCP server, and the team prefers to keep the credential on its own machine instead of storing it in a vault.

The fit is a custom tool with the authenticated call moved to the brewery's side. Declare the tool on the agent with no credentials. The orchestrator, meaning the brewery's process that reads the session's SSE event stream, waits for an allowed `agent.custom_tool_use` event, runs the program with its own credential, and replies with `user.custom_tool_result`. The agent's container never sees the secret.

The same approach covers API keys and tokens. Teams willing to use a vault should first check the `environment_variable` credential, the first-class option for cloud environments, which self-hosted sandboxes don't yet support.